**How to read effective spend limits with the Anthropic Terraform provider**

The `anthropic_beta_effective_spend_limits` data source reports each organization member's effective spend limit and spend so far, period by period. Results arrive as rows in a read-only list named `items`. The data source belongs to the Anthropic Terraform provider, `anthropics/anthropic`, which is public beta pre-release software and may have breaking changes that require configuration updates.

**Step 1. Start with no arguments.** All three arguments are optional, so an empty block is valid. Without `period`, the report has one row per period that each member resolves a spend limit for.

```hcl
data "anthropic_beta_effective_spend_limits" "all" {}
```

**Step 2. Narrow by period.** The `period` argument is a List of String that restricts the report to the limit periods it names.

**Step 3. Narrow by member.** The `user_ids` argument, also a List of String, takes tagged user IDs of the form `user_...`. It accepts at most 100 entries.

**Step 4. Cap the fetch if needed.** The `max_items` argument is a Number that sets the maximum number of items to fetch. Leaving it unset or setting it to 0 fetches all items.

```hcl
data "anthropic_beta_effective_spend_limits" "filtered" {
  period    = ["monthly"]
  user_ids  = ["user_..."] # replace with real tagged user IDs
  max_items = 50
}
```

**Step 5. Avoid empty lists.** For both `period` and `user_ids`, an empty list matches nothing. A configuration that wants a row for every period should omit `period` and should not write `period = []`.